The `status` field that the `/matter-intake` skill writes to `_log.yaml`, the matter log of Anthropic's litigation-legal plugin in the claude-for-legal repository, is derived from the matter's `source`, meaning how the matter arrived. The skill's YAML comments give the mapping:

```yaml
  # status is derived from source:
  #   source: pre-suit-threat | demand-letter           → status: threatened
  #   source: complaint-served | subpoena | regulator-inquiry → status: active
  #   source: internal-report                           → status: threatened (default) or active if formal process has started
```

Only `internal-report` can produce either value: it yields `threatened` unless a formal process has already started.